Thousands of smart thermostats drop offline on a cold night, and the engineer on duty is close to using up her Claude allowance. Her company has no routine for giving extra room and taking it back afterward.

For Claude Enterprise organizations, the Spend Limits API supports a four-step routine, with the raise gated on the company's incident management system:

1. Read the member's current cap with `GET /v1/organizations/spend_limits/effective` and record it.
2. Raise the cap with `POST /v1/organizations/spend_limits`.
3. If broader access is needed, add the member to a pre-provisioned incident-responders group whose custom role grants it.
4. When the incident system marks the incident closed, undo both changes: restore the recorded limit (or delete the override if the member had none) and remove the group membership.

The spend limit calls use an Enterprise Admin API key, with `read:spend_limits` for reads and `write:spend_limits` for writes.